**The `ReportFindings` tool and text findings from `/code-review`**

`ReportFindings` is the tool Claude uses to report `/code-review` results in a host application that requests the findings list, such as the desktop app. Such a request applies at every effort level. Other Claude Code runs don't use it this way. In a terminal session, where the review runs as a forked subagent, and in a `-p` run with text or JSON output, Claude gives the findings as text in the reply.